**Getting a multi-agent review of a branch or pull request**

A developer who wanted several agents to analyze and critique code in parallel, with the work running in the cloud, got a Claude Code command for it on April 16, 2026, in version 2.1.111. The command is `/ultrareview`. To review a particular GitHub pull request, the developer supplied its number as `/ultrareview <PR#>`, and Claude Code fetched that PR. Leaving the argument off pointed the review at whatever branch was currently checked out.